With the Google Sheets plugin from the Claude marketplace, Claude can perform both reading and editing tasks in a spreadsheet. On the reading side, it can look up values and summarize and analyze data. On the editing side, it can update cells, write formulas, and add rows, columns, and tabs. It can also build charts, filters, and formatting.